**One long brief, or short messages as ideas come to me? Using Claude Opus 4.8 for a refactor.**

Write the brief. Claude Opus 4.8 is more autonomous than prior models, so a well-specified, clear and accurate task description given upfront helps maximize its performance, and it keeps down the extra tokens spent after user turns. For your refactor, the opening message should say what to change, why you want it, and which constraints apply. The opposite pattern, an ambiguous or underspecified request revealed piece by piece over multiple user turns, tends to reduce token efficiency in comparison, and sometimes it reduces performance as well.